**New to the Claude API here. There are so many ways to save money! Where do I begin, and is caching something I turn off once costs come down?**

Begin with prompt caching, and leave it enabled for good. Caching bills input that has already been cached at the model's cache-read rate, a small, model-specific fraction of the base input price. It's a free win: the bill drops and output quality doesn't. In Anthropic's measurements it was the largest single cost lever across all the models and benchmarks tested, reducing agent-loop cost several-fold at high cache hit rates. Those results are directional, so measure your own project. Caching is a permanent part of the setup, and it remains active while you work through later levers such as input hygiene, batch processing, effort and model choice.